**Q: I'm new to securing AI agents, and my manager wants a step-by-step plan. Does Anthropic suggest an order for doing things?**

A: It does. Anthropic's "Zero Trust for AI Agents" guide says successful agent implementation requires a defined, repeatable process, and it lays out a phased workflow built on the security architecture that the guide describes. The first four phases are:

1. Identify requirements
2. Manage supply chain risks
3. Define agent boundaries
4. Defend against prompt injection

According to the guide, each phase addresses specific security controls while mitigating the threats it has identified. Requirements come first, so the regulatory needs, operational goals and constraints are settled before any building starts.